A sales rep has heard that Anthropic offers a ready-made kit for sales work in Claude Cowork, and he wants it working before his afternoon of account prep.

The kit is a plugin, a packaged set of skills bundled with the connectors those skills depend on. Anthropic publishes plugins in its marketplace for common roles, sales among them. To install one, he opens Customize → Plugins in Cowork and browses for the plugin that matches his work. He clicks Install, then approves the connectors that the plugin uses.

The plugin's skills become available immediately, so he can put them to use on the afternoon's accounts. The plugin works as it is, and he can also shape it to his team later.